Admins at a camera-rental shop sign in to manage their Claude setup with individual logins, outside the company's central sign-in system. The engineering lead notices that these same people can reconfigure the private path from Claude to the rental-calendar tools, and none of the company's session rules apply to them there.

That path is an MCP tunnel on Claude Platform, a research preview feature, and the recommended fix is to enable single sign-on (SSO) for the organization. Tunnels, federation rules and service accounts are all managed in the Claude Console. With SSO enabled, the identity provider's session controls are enforced on the admins who can change those three things, so the shop's existing session rules cover them as well.